Midway through a Claude Managed Agents session, a user may supply another file for the agent. The running session can take it: upload the file, then attach its ID to the open session. An ID beginning with `sesrsc_`, such as `"sesrsc_01ABC..."`, identifies the resource that results, and it is the value used later to detach the file. The Ruby SDK call that performs the attachment is the beta method `client.beta.sessions.resources.add`:

```ruby
resource = client.beta.sessions.resources.add(session.id, type: "file", file_id: file.id)
```